When an editor clicks "Publish" in a cookbook-layout tool, the agent's scratch folder of page proofs has no further use, and the team wants that disk space back promptly. Their first idea was to shorten the cleanup timer for the whole cluster.

Self-hosted Claude Managed Agents on Kubernetes has a more direct route: archive that one session once its turn has ended. The dispatcher, the component that gives each session its sandbox pod, then usually deletes the session's `/workspace` volume within about 5 minutes.

The cluster-wide timer, `dispatcher.retentionDays`, is a poor substitute. It sets when the dispatcher can delete an idle volume, and the dispatcher may keep one longer than that. For a session whose files have to go, archiving is the action to take. One exception applies: under a storage class with the reclaim policy `Retain`, the disk and its files outlast the deletion.